# How to Pick a Protocol Version in an MCP Client over STDIO

This procedure comes from SEP-2575, "Make MCP Stateless" (created 2025-06-18), a Final proposal for the Model Context Protocol (MCP). Confirm details against the current MCP specification, since the proposal does not track later changes. Here a "new-style" version is one that needs no initialization, and a "legacy" version is one that requires the `initialize` handshake.

## Check whether the probe applies

The probe is meant for a client that speaks both a new-style version and a legacy version. Over STDIO such a client cannot count on a per-request error to reveal which version the server runs, so it **SHOULD** send `server/discover` first and decide from the reply.

A client that knows only new-style versions can skip the probe. It sends requests with its preferred version and deals with any `Unsupported protocol version` error in the normal way.

## Run the probe

1. Send `server/discover`, setting the MCP Protocol Version `_meta` field to the new-style version that the client prefers.
2. When the server supports that version, or any other new-style version that the client also supports, use the discovered version for the requests that follow.
3. When the reply is `Unsupported protocol version` or `Method not found`, switch to the legacy version that the client supports and perform the `initialize` handshake.

## The role of `server/discover`

SEP-2575 breaks the old handshake, which blended protocol negotiation with capability discovery, into single-purpose RPCs. Discovery belongs solely to `server/discover`. Capabilities travel on a per-request basis, in the `_meta` field or through the `subscriptions/listen` RPC.